"Zoom Apps vs Meeting SDK (Common Confusion)" is a concept page in the Zoom Apps SDK skill, `zoom-apps-sdk`, which belongs to the partner-built Zoom plugin in Anthropic's knowledge-work-plugins GitHub repository. The Zoom plugin is a Claude plugin for planning, building and debugging Zoom integrations. The page reports a pattern seen in forums: developers try to use Meeting SDK concepts inside Zoom Apps, or the other way round. Zoom Apps run inside the Zoom client, while the Meeting SDK embeds the Zoom meeting experience in a developer's own app.